# `editor.py`, `shell.py`, `open_app.py` and `default.sb` in computer-use-best-practices

`editor.py`, in `computer_use/tools/` of the computer-use-best-practices project in anthropics/claude-quickstarts, offers view, create, str_replace and insert operations in the scratch directory. `shell.py` provides sandboxed bash and python with an output cap, and `open_app.py` runs `open -a ...`. The file `sandbox/default.sb` is the profile for the Mac-specific `sandbox-exec`.

```
computer_use/
  tools/
    editor.py           view/create/str_replace/insert in scratch dir
    shell.py            sandboxed bash + python with output cap
    open_app.py         `open -a ...`
sandbox/default.sb      sandbox-exec profile
```